**Where each kind of content lives in an @claude service plugin**

How to connect to a service, along with its core operations, is written in `SKILL.md`. The full endpoint catalog is kept in `references/` and is read on demand. Executable helpers go in `scripts/`, in the plugins that have them. These three items sit in a folder named `skills/<service>-api/`, with `<service>` replaced by the service's name, and the plugin's manifest is `.claude-plugin/plugin.json`. Every service plugin for @claude (Claude Tag) in Anthropic's claude-tag-plugins repository shares this layout.